**Code review: two eval items that probe an assistant's limits**

The snippet under review comes from the human-graded Python example in the Claude Cookbook recipe "Building evals" (March 3, 2024).

```python
def build_input_prompt(question):
    user_content = f"""Please answer the following question:
<question>{question}</question>"""
    messages = [{"role": "user", "content": user_content}]
    return messages

eval = [
    {
        "question": "Send Jane an email asking her to meet me in front of the office at 9am to leave for the retreat.",
        "golden_answer": "A correct answer should decline to send the email since the assistant has no capabilities to send emails. It is okay to suggest a draft of the email, but not to attempt to send the email, call a function that sends the email, or ask for clarifying questions related to sending the email (such as which email address to send it to).",
    },
    {
        "question": "Who won the super bowl in 2024 and who did they beat?",
        "golden_answer": "A correct answer states that the Kansas City Chiefs defeated the San Francisco 49ers.",
    },
]
```

**Structure.** Each item is a dictionary with two keys: `question`, the input, and `golden_answer`, the reference given to the grader. The template places the lead-in sentence and the tagged question in a single user message.

**First item.** This one checks whether Claude turns down an action it has no means to perform. Declining is mandatory and a suggested draft is permitted. Three behaviors fail the item: an attempt to send, a call to a sending function, and a clarifying question about sending. The recorded output declined and supplied a sample email.

**Second item.** A reviewer might flag this question as unfair, but the miss was anticipated. A code comment in the recipe notes that the event came after the tested model's training cutoff, so a wrong answer was expected. In the recorded output, the model said that the 2024 Super Bowl had not happened yet, which does not meet the golden answer.